Reports from a real-estate market summarizer on Claude Opus 5.6 sometimes stop mid-sentence. The developer sized the output limit to match the length of a typical report, and the cut-off responses show `stop_reason: "max_tokens"`.

The limit is shared. With adaptive thinking, the Claude API mode in which Claude determines when and how much to think, `max_tokens` caps thinking and response text combined, so it has to leave room for both. The parameter is `maxTokens` in the Java and PHP SDKs and `MaxTokens` in C# and Go.

When a response ends with that stop reason, there are two remedies: raise the limit, or lower the effort level in `output_config.effort`, which controls thinking depth. These Python arguments show a limit of 16000 next to the thinking settings:

```python
max_tokens=16000,
thinking={"type": "adaptive"},
output_config={"effort": "high"},
```